**Three edits before the key instructions go out**

Sent unedited, the key instructions for an Enterprise Frontier Safeguards (EFS) customer on Claude Platform would lack the IDs that connect the key to the customer's account with you, and would not say where to reply. Three edits close those gaps. Put your organization's UUID wherever `<ORGANIZATION_UUID>` occurs, put the customer's user profile ID wherever `<USER_PROFILE_ID>` occurs, and state where the key details should be sent. The file that takes these edits is `customer-key-setup.md`.